`POST /api/v2/logs` is the Datadog endpoint that ingests logs. The datadog-api skill in Anthropic's claude-tag-plugins repository warns that it does not use the `api.` host seen in base URLs such as `https://api.datadoghq.com`. Its host is instead:

```
http-intake.logs.${DD_SITE}
```

Here `${DD_SITE}` stands for the organization's Datadog site.